In Anthropic's Claude for Law School Clinics plugin, `/draft` generates first drafts, `/client-letter` produces routine correspondence from templates, and `/status client` gives a case summary aimed at the client. These commands are where two deprecated skills now send their users. `/draft` is the destination for `form-generation`, while `/client-letter` and `/status client` together are the destination for `plain-language-letters`. The `legal-clinic` plugin in the claude-for-legal repository keeps both old skills as reference-only folders.